**Why a transparency log checkpoint does not parse as JSON**

Feeding the response of `GET /v1/compliance/transparency_log/checkpoint` to a JSON parser is a mistake, since the beta Access Transparency transparency log returns checkpoints as `text/plain`. The text is read line by line: first the log's origin string, next the tree size written in decimal, then the root hash in base64. After an empty line come the signatures, and their number matches the number of keys that signed. A signature line is recognizable by its leading em dash (U+2014), followed by the origin and a final base64 value. This layout is a C2SP signed note.